The row menu beside each tunnel on the Claude Console's MCP tunnels page holds the **Archive** action. It applies to the tunnel in that row, so check the tunnel's name before selecting it. The choice cannot be reversed, and the tunnel stops accepting connections immediately. MCP tunnels, which route traffic to MCP servers that run in a private network, are in research preview on Claude Platform.